Two scripts at a bakery franchise run identical code to fetch Claude activity events. One works and the other is refused. The only difference is that the failing script uses an admin credential made last spring, before anyone switched on the activity export capability.

Timing explains it. A Claude Console Admin API key (`sk-ant-admin01-...`) created while the Compliance API was not enabled for the organization does not carry the scope `read:compliance_activities`. Calling the Activity Feed with it returns 403 with the type `permission_error`:

```text
GET /v1/compliance/activities
```

The older key is still valid, which is why the status is 403 and not 401. The `Got:` list in the message shows the scopes it holds, and `read:compliance_activities` is missing there. The developer should give the failing script a key that carries the scope, such as a Console Admin API key created while the Compliance API is enabled.